# Forum thread: "Where is `ThinkingConfigParamOfAdaptive` in the Anthropic Go SDK?"

**Question.** My editor autocompletes `anthropic.ThinkingConfigParamOfEnabled`, but I want adaptive thinking on Claude Sonnet 5.6 and there is no `ThinkingConfigParamOfAdaptive` next to it. How am I supposed to build it?

**Accepted answer.** That function does not exist. The helper you found builds budget-based thinking, where you pass a token count `N`. Adaptive thinking, the mode in which Claude decides on the fly whether to reason and for how long, has no helper, so you write the union as a struct literal.

The `Thinking` field of `anthropic.MessageNewParams` has the type `anthropic.ThinkingConfigParamUnion`. Its variants are pointers, which is why the value goes in a variable first and you then take its address:

```go
adaptive := anthropic.ThinkingConfigAdaptiveParam{Display: anthropic.ThinkingConfigAdaptiveDisplaySummarized}
params := anthropic.MessageNewParams{
    Model:     "claude-sonnet-5-6",
    MaxTokens: 16000,
    Thinking:  anthropic.ThinkingConfigParamUnion{OfAdaptive: &adaptive},
    Messages: []anthropic.MessageParam{
        anthropic.NewUserMessage(anthropic.NewTextBlock("Is 391 prime?")),
    },
}
```

The off switch follows the same pattern, `OfDisabled: &anthropic.ThinkingConfigDisabledParam{}`, but only some models accept it. Yours does not, and neither do Claude Opus 5.6 and Claude Opus 5.5.

**Second answer.** To add to the above: on Claude Sonnet 5.6 you can get thinking with no `Thinking` field at all. That model, like Claude Opus 5.6 and Claude Opus 5.5, always thinks, and an unset field is equivalent to the adaptive union. Do not fall back on the helper that autocomplete offered: a token budget returns a 400 on all three models, and so does `OfDisabled`.

**Comment from the asker.** So how do I control what the reasoning costs?

**Reply.** Adaptive thinking is the recommended mode for Claude 4.6+ models, and its companion is the `effort` parameter, which trades cost against quality. In Go that is `Effort` under `OutputConfig`.